# Client View and Component View Compared: Zoom Meeting SDK for Web

The Zoom Meeting SDK for Web embeds Zoom meetings in web applications, and it offers two ways to do so. Client View shows a full-page meeting in the familiar Zoom interface. Component View is an embeddable meeting placed inside the application's own page. The `zoom-meeting-sdk-web` skill, part of the partner-built Zoom plugin in the anthropics/knowledge-work-plugins repository, sets the two side by side in a quick reference.

| Aspect | Client View | Component View |
|---|---|---|
| Entry object | `ZoomMtg` | `ZoomMtgEmbedded.createClient()` |
| API style | Callbacks | Promises |
| Events | `inMeetingServiceListener()` | `on()`/`off()` |

**Entry object.** Client View code works through the `ZoomMtg` object. Component View code first creates a client by calling `ZoomMtgEmbedded.createClient()` and then works through that client.

**API style.** The skill describes Client View as callback-based, meaning that the developer supplies functions for the SDK to call. It describes Component View as Promise-based, so operations such as `client.init` and `client.join` can be awaited, as they are in the skill's minimal Component View implementation.

**Events.** Each view has its own mechanism for meeting events. Client View handles them with `inMeetingServiceListener()`, while Component View uses the pair `on()` and `off()`.

The three rows also help identify an unfamiliar piece of code. A file that refers to `ZoomMtg`, passes callbacks and calls `inMeetingServiceListener()` is written for Client View. A file that calls `ZoomMtgEmbedded.createClient()`, awaits Promises and uses `on()`/`off()` is written for Component View.